# Briefing for supervising professors: the limits of `/client-comms-log`

`/client-comms-log` is a skill in the legal-clinic plugin of Anthropic's claude-for-legal repository. It formats and appends a student's entry after each client contact. Professors who plan to rely on the log should know how it gets filled, what reads from it and what it leaves out.

**No automatic feed.** The skill does not log from outside systems. Its documentation notes that if a clinic uses a case management system, with Clio as the named example, an integration could pull call logs and emails automatically. It labels this "a future add; not v1."

**No enforcement.** A call that a student never logs is invisible to the skill. The documentation says so directly and calls log hygiene "a clinic-culture problem". The skill's contribution is limited to making logging easy.

**A downstream reader.** Memos produced by `/semester-handoff` draw on the log's `--summary` mode, a one-paragraph condensed read, for each case. That output fills the communications-history section of the memo. Taken with the two limits above, this means the section reflects the contacts that were entered in the log and cannot show the ones that were not.

**No privileged material.** Privileged or attorney-only notes are outside the skill's scope. When a student needs to record strategic thinking about a case, its place is the case's internal analysis file, and the communications log is not used for it.

For supervision, the skill offers `--patterns`, which scans a log for unanswered client communications, missed follow-ups, language issues, tone shifts and contact gaps.